**Numbering lines when returning a memory file to Claude**

Five spaces, the digit `1`, a tab, then the text: that is how the first line of a stored file looks when a handler returns it to Claude. Numbers are 1-indexed and right-aligned, with space padding filling a width of 6 characters, so `100` gets three leading spaces. A header naming the path comes first. This layout is the recommended file output of `view`, a command of the Claude API memory tool.

```text
Here's the content of {path} with line numbers:
{line_numbers}{tab}{content}
```